**Remembering a user's preferences across sessions with the Claude Agent SDK**

An agent that recalls "I prefer bullet points over paragraphs" in a later session has two jobs to cover: deciding what is worth keeping, and getting the kept notes back into context without being asked. The Agent SDK workshop's guided demo, written in Python, assigns the decision to a model-called tool named `save_memory`. Automatic injection goes to an SDK-triggered hook on the `UserPromptSubmit` event, which returns the notes as `additionalContext`. This tool-and-hook pair is the demo's memory feature, and it is switched on in `config.py`:

```python
ENABLE_MEMORY = True
```